Read the entire request body, then send status 200, `Content-Type: application/json` and the body `{"action": "allow"}`: those steps produce an allow verdict. The full read matters since a conversation transcript may run to megabytes. With Python's `BaseHTTPRequestHandler`, declaring HTTP/1.1 lets one connection stay open from verdict to verdict.

```python
from http.server import BaseHTTPRequestHandler


class VerdictHandler(BaseHTTPRequestHandler):
    protocol_version = "HTTP/1.1"  # keep the connection open

    def do_POST(self):
        self.rfile.read(int(self.headers.get("Content-Length", 0)))
        verdict = b'{"action": "allow"}'
        self.send_response(200)
        self.send_header("Content-Type", "application/json")
        self.send_header("Content-Length", str(len(verdict)))
        self.end_headers()
        self.wfile.write(verdict)
```

Served over public HTTPS, this handler is the smallest working integration for Inference hooks, the Claude Enterprise feature in which Anthropic asks your server for verdicts.